**How broad is Harvey's legal research coverage?**

Harvey's Claude Marketplace listing puts it at 500+ legal sources in 60+ jurisdictions. The legal research feature of Harvey, a legal AI platform powered by Claude, searches across those sources and, in the provider's words, returns "a clear answer with citations your team can verify." The listing therefore describes more than a list of search hits. Harvey gives an answer to the research question and attaches citations so that lawyers can confirm the authority behind it. Both figures are stated with a plus sign, as minimums, and they come from Harvey's own product description.